The handler that `createMcpHandler` returns in the Model Context Protocol (MCP) TypeScript SDK v2 supports two generations of clients over Streamable HTTP. It serves clients on the 2026-07-28 protocol revision as well as older 2025-era clients, and it does so from the same server factory, the function (such as `createServer`) that builds an `McpServer`. Neither kind of client is given a session.

```typescript
const handler = createMcpHandler(createServer);
```